The support tool at a small bicycle-rental company answers riders through the Claude API. Its lone developer, Ingrid, has been writing her own wrapper for each outside service that the tool needs to reach, and the wrappers are piling up.

Before writing another, she can check whether the company behind the service runs a remote MCP server. Several companies have deployed such servers, which give remote access to services and tools through the MCP protocol. Developers connect to them from the Claude API by using the Anthropic MCP connector API.

If her vendor has one, Ingrid reads that server's documentation, makes sure she holds the necessary authentication credentials, and follows the vendor's connection instructions. The example servers that Anthropic lists are third-party services, and Anthropic does not own, operate or endorse them. She should connect only to a server she trusts, after reviewing its security practices and terms.